Anthropic's canvas-design skill, in the anthropics/skills GitHub repository, gives Claude specific font instructions. It says to use different fonts if writing text, to search the `./canvas-fonts` directory, and to download and use whatever fonts are needed. The skill also asks that typography be part of the art itself: "if the art is abstract, bring the font onto the canvas, not typeset digitally."